Chartography is a public Surge AI benchmark of 100 chart-reading questions over dense, real-world charts, and it was used to measure the Claude Cookbook zoom tool, which returns magnified crops of image regions. Adding the tool raised claude-fable-5 from 29% to 73% accuracy (+44 points) and claude-sonnet-5 from 13% to 44% (+31 points). These were single-pass measurements run on the public Claude API on 2026-07-18, and a model judge graded the free-form answers.